**My template sometimes renders the compaction `instructions` as an empty string. What prompt does Claude get then, and what happens when it's filled in?**

Only a non-blank `instructions` value takes effect. In on-demand compaction (Claude API, beta header `compact-2026-09-04`), the API's own summarization prompt is the default, and a non-blank string of up to 16,384 characters replaces it completely rather than adding to it. Your text has to work as a whole prompt:

```json
{
  "compaction": {
    "type": "summarize",
    "instructions": "Summarize this trip-planning chat. Retain chosen cities, dates and open questions. Do not call tools."
  }
}
```

What the summarizer reads doesn't depend on this choice. With the default prompt or your own, it sees the entire conversation, earlier thinking included.